**The three-branch join for a resumed Claude stream (Python)**

This join builds `reply` after an interrupted Messages API stream has been resumed. `partial` is all text received before the interruption, `saved` is `partial` without its last word, `gap` is the whitespace that came before the removed word, and `rest` is the resumed text. An empty `rest` keeps `partial`. A `rest` that opens with whitespace or one of `.,;:!?)` attaches directly to `saved`. Any other `rest` gets `gap` in between. The resume method covers text only, on Claude 4.6 and later models.

```python
if not rest:
    reply = partial
elif rest[0].isspace() or rest[0] in ".,;:!?)":
    reply = saved + rest
else:
    reply = saved + gap + rest
```